**What leaked MCP Tunnels credentials allow**

*Worst case: what happens if our MCP Tunnels credentials leak? I'm guessing an attacker would need every key we have.*

They would need less than that. With MCP Tunnels, the private beta feature that connects Claude to MCP servers in your private network, an attacker who obtains your tunnel token plus either one of your TLS private keys could impersonate your MCP Gateway, the component that terminates the inner TLS encryption on your side. From that position, they could read MCP request payloads, including OAuth tokens.

Protect the token and the keys according to your organization's security requirements, covering file permissions, encryption at rest, and secrets management. If you suspect a compromise, notify Anthropic.